**I added a follow-up message inside my Claude tool runner loop, and now Claude's tool call and its result are missing from the history. Is this a bug?**

That's the intended behavior. Changing the runner's messages in the loop body means you've taken over message history for that iteration. The beta SDK tool runner then appends neither the assistant message nor the tool results from that turn, and keeping the conversation valid becomes your job.

If the turn should count, add both pieces yourself: the assistant message and a tool result, followed by your extra message. If you meant to discard the response and resend, leaving them out is what produces the retry.